**Letting Claude read the team's files, schedule and mail in a channel**

Every Monday, the operations lead at a furniture wholesaler copies rows out of an inventory spreadsheet and pastes them into the team channel so that Claude can summarize them. She does the same with supplier emails and the delivery calendar.

Claude Tag can read that material directly. Once an admin connects Google Drive, Google Calendar and Gmail to Claude Tag, Claude can read documents, spreadsheets, calendar events and email in any channel where the connector is on. The admin adds each one under **Organization settings > Claude Tag > Claude's connectors**.

The connector gives Claude a credential of its own. Claude doesn't connect to Google as the operations lead or as whoever asks the question, so the material has to be visible to the Google identity behind that credential.